`resourceLinks`, a key of `UserMessage.tool_use_result` in the Python Agent SDK, is what an app should read to render the files that an external MCP server returned. Claude receives each `resource_link` block as a line of text in the tool result, and parsing that text is not the recommended route. The key offers the links as a list of dicts. It needs Python Agent SDK 0.2.150 or later and Claude Code v2.1.257 or later.

```python
result = message.tool_use_result or {}
files = result.get("resourceLinks", [])
```